Intuit Accountant Suite, a Claude connector for firms working on QuickBooks client books, includes a family of bank feed tools whose names begin with `bank_feed_`. Among them are these nine:

```
bank_feed_categorize
bank_feed_get_match_candidates
bank_feed_list_transactions
bank_feed_list_connections
bank_feed_review
bank_feed_sync
bank_feed_run_read
bank_feed_check_posting_status
bank_feed_delete_excluded
```

The connector lets a firm connect bank and card accounts and categorize and match transactions as they arrive.